**Removing the web page without breaking nightly jobs**

A music-royalty calculator talks to its self-hosted Claude Managed Agents server only from code. To hide the browser page, a developer wrote a proxy rule, which is awkward because the page shares its address with the API.

A setting replaces the rule. The server serves its console by default, and `serve: false` in the `console` section of the settings file turns it off. If the file has no such section, add it:

```yaml
console:
  serve: false
```

Then restart the servers. After the restart, the server stops serving the console, while agents and sessions keep working through the API. The nightly royalty jobs continue to run, and the team can still do its work from code or the `ant` CLI.